**Zoom Whiteboard MCP server: transports and URLs**

Whiteboard MCP is one of the Model Context Protocol (MCP) surfaces that Zoom hosts, with its own pair of endpoints. The partner-built Zoom plugin for Claude lists them as follows:

| Transport | URL |
|---|---|
| Streamable HTTP (recommended) | `https://mcp-us.zoom.us/mcp/whiteboard/streamable` |
| SSE (fallback) | `https://mcp-us.zoom.us/mcp/whiteboard/sse` |

Within the plugin, which lives in the anthropics/knowledge-work-plugins repository, Whiteboard MCP is covered by a dedicated whiteboard skill, and the zoom-mcp skill points readers to it.